A team may want Claude Code to leave test files alone while it fixes a bug, or to refuse changes to migrations and infrastructure that have no change ticket. Neither need involves a deployment, yet both are met by the tool that also guards releases: a hook used as an approval gate. A hook is a script that can allow, ask about, or block an action before Claude takes it. Since hooks apply anywhere Claude acts, the release gate is only their clearest use, and build and test work can be gated too.